**I saw `-d 'date=2026-09-01'` in a curl call for Claude artifact analytics. Doesn't that mean the date goes in a request body and I should treat it as a POST?**

No. The Get Artifact Activity endpoint of the Claude API is a GET to `/v1/organizations/analytics/artifacts`, and `date` is a query parameter. The curl command pairs `-d` with the `-G` flag, and that combination sends the value as a query parameter on a GET request:

```bash
curl -G https://api.anthropic.com/v1/organizations/analytics/artifacts \
    -H 'anthropic-version: 2026-10-21' \
    -H "Authorization: Bearer $ANTHROPIC_API_KEY" \
    -d 'date=2026-09-01'
```

Keep `-G` in place when you adapt the command. In any other HTTP client, issue a GET with `date` in the query string, formatted as a UTC YYYY-MM-DD day, using a key with the `read:analytics` scope.